The Claude Customer Support Agent quickstart, one of the projects in the anthropics/claude-quickstarts repository on GitHub, builds its chat interface from shadcn/ui components. Its README lists several places to customize the result. The UI components sit in the `components/ui` directory and can be modified there. The theme can be adjusted in `app/globals.css`. Layout and functionality are changed by editing the individual component files.